**How do I check that my Claude Code plugin's plugin.json is valid before I share it?**

Run `claude plugin validate`, which is the authoritative check for a plugin manifest. Call it from your shell and pass the plugin directory:

```bash
claude plugin validate ./my-plugin
```

You'll get one of three results. `Validation passed` means the manifest loads. `Validation passed with warnings` means it loads too, though the validator spotted something you should fix. `Validation failed` means there's an error, such as a type mismatch or a missing path, and Claude Code will report that same problem when it loads the plugin.